**Is Opus the top tier? I need to label a huge pile of records, and a script can verify each label.**

Not among the newest models that Anthropic measured for cost optimization. Ordered from lowest to highest cost and capability, they are Claude Haiku 5.5, Claude Sonnet 5.5, Claude Opus 5.5, and Claude Fable 5.2. Fable 5.2 is the frontier model, one step above Opus 5.5.

For your job, start at the other end. High-volume work with outputs you can check is the case where Claude Haiku 5.5 is the model to try first, and your script supplies the check. Should quality fall short, try the next tier up, Claude Sonnet 5.5, at its default effort, and compare the models on cost per completed task.